The search-strategies reference of the cowork-plugin-customizer skill, in Anthropic's knowledge-work-plugins repository, sorts its queries into two groups. "Finding Tool Names" covers six categories of software an organization may use: source control, project management, chat, analytics, design and CRM. "Finding Organization Values" covers three: workspace/project IDs, team conventions, and channel/team names. All of them serve to gather organizational context while a plugin is being customized.